**Q: I've got SMART auth working on my sandbox FHIR server. Where in the metadata do I publish the authorize and token URLs?**

Put them in `rest.security` of the CapabilityStatement, the resource returned by `/metadata`. The sample in the `fhir-developer` skill of Anthropic's Claude for Healthcare plugin declares the service code `SMART-on-FHIR` from `http://terminology.hl7.org/CodeSystem/restful-security-service`. It then adds the extension `http://fhir-registry.smarthealthit.org/StructureDefinition/oauth-uris`, which nests two further extensions, `authorize` and `token`. Each gives its endpoint as a `valueUri`:

```json
"security": {
  "service": [{"coding": [{"system": "http://terminology.hl7.org/CodeSystem/restful-security-service", "code": "SMART-on-FHIR"}]}],
  "extension": [{
    "url": "http://fhir-registry.smarthealthit.org/StructureDefinition/oauth-uris",
    "extension": [
      {"url": "authorize", "valueUri": "https://auth.example.org/authorize"},
      {"url": "token", "valueUri": "https://auth.example.org/token"}
    ]
  }]
}
```